**Finance thinks long prompts on Claude Sonnet 4.6 are a beta feature with special pricing. True?**

That belief predates March 13, 2026. On that day the 1M token context window left beta for Claude Sonnet 4.6 and Claude Opus 4.6, and it came at standard pricing. Requests over 200k tokens began working automatically on those two models, with no beta header to add. The change did not extend to the older Sonnet models: for Claude Sonnet 4.5 and Claude Sonnet 4, the 1M window remained in beta at that date, and Anthropic retired that beta on April 30, 2026. Confirm that your traffic really goes to Sonnet 4.6 before you update the forecast.